A hobbyist building a Windows meeting recorder suspects her wait loop is not handling any system messages, since her Zoom callbacks stay silent, and she wants visible proof. The Windows message loop troubleshooting guide in the meeting-sdk skill of the Zoom plugin (partner-built/zoom-plugin in anthropics/knowledge-work-plugins) offers a helper for this:

```cpp
void ProcessMessagesWithDebug() {
    MSG msg;
    int messageCount = 0;
    while (PeekMessage(&msg, NULL, 0, 0, PM_REMOVE)) {
        messageCount++;
        TranslateMessage(&msg);
        DispatchMessage(&msg);
    }
    if (messageCount > 0) {
        std::cout << "Processed " << messageCount << " messages" << std::endl;
    }
}
```

It empties the queue, translates and dispatches each message, and counts them. The "Processed N messages" line appears only when at least one message was handled, so idle passes print nothing. Because the Zoom Windows SDK delivers callbacks through these messages, the output shows whether pumping is happening.